A teaching fellow at a civil rights clinic is preparing orientation notes on Anthropic's legal-clinic plugin from the claude-for-legal repository. He wants to tell students which options they will see at the end of an intake, and whether the list is always the same.

The plugin's client-intake skill, `/legal-clinic:client-intake`, closes with a next-steps decision tree, a set of options from which the lawyer picks. It has five default branches:

- draft the X
- escalate
- get more facts
- watch and wait
- something else

His notes should not promise that exact list every time. The skill calls the five branches "a starting point, not a lock-in" and tells Claude to customize the options to what the skill just produced. Students should therefore expect choices fitted to the intake summary in front of them, with the five defaults as the base from which those choices are adapted.